**Q: Why are the deal table headers a different color on the S&P Global IB tear sheet?**

A: M&A Activity is treated as the signature part of the document, and the color is meant to catch the eye on a scan. The formatting notes in the Investment Banking / M&A reference of S&P Global's tear-sheet skill specify the Accent color `#2E75B6` as fill, with white bold text, for M&A table headers. That is the only departure from the standard header color, `#D6E4F0`. The same notes give the most visual weight to Business Overview and Segment Breakdown. Business Relationships gets 6pt between each relationship group and full descriptors on each entry when space permits.